**I want to run the Claude Managed Agents server on our own infrastructure. Who do I talk to first?**

Contact your Anthropic account team. They are the ones who take requests for access to self-hosted Claude Managed Agents, the version in which you run the server yourself on Docker Compose or Kubernetes.

It's worth finding out whether you already have access before you ask. If you belong to a Claude Console organization that has been granted it, sign in to the Claude Console at https://platform.claude.com and switch to that organization.

Once you're running a server, it sends model calls to the Claude API by default, and the `inference.provider` setting can redirect them to a cloud provider or your own model gateway.